**The default workspace and 30-day retention**

The default workspace in a Claude Console organization receives more than the traffic that developers deliberately send to it. Some apps let people sign in with a Claude Console account without choosing a workspace, and requests from those people fall back to the default workspace. When an organization with legacy zero data retention (Legacy ZDR) enables 30-day retention on the default workspace, the setting covers these fallback requests too. An organization that doesn't want them retained should enable 30-day retention for a different workspace.